**Is there a dedicated compaction endpoint in the Claude API? I'm trying to work out what the feature's retention status actually attaches to.**

For threshold compaction, the applicable endpoint is the ordinary one: `/v1/messages` used with `context_management`. This beta feature runs inside a regular Messages API request, where a `compact_20260112` edit in `context_management.edits` has the API summarize older context after input tokens reach the trigger. Its data handling status covers that combination of endpoint and parameter, and it has two parts. The feature is eligible for zero data retention, with restrictions that apply to Covered Models, and it is not HIPAA eligible. These requests also need the beta header `compact-2026-01-12`.